A school office manager works on an older Windows PC with many programs open. Cowork starts there, but halfway through a large spreadsheet job a command hangs for a long time and then fails, with no clear reason given.

Low memory is a likely suspect. In third-party (3P) deployments, Claude Desktop v18.19841.1 (2026-12-01) changed Cowork's workspace on Windows to take memory as it needs it, so it can start on computers that are low on memory. If memory runs out later, a command can fail after a long wait or the workspace can stop, usually with no message about memory.

Because the app usually won't name memory as the cause, she or her IT contact should check how much memory the PC had free during the job.